An IT generalist at a nonprofit has his Linux bot entering board meetings on Zoom. Now he needs it to gain access to the meeting's sound, and he wants to know when to ask and in what order.

The "Transcription Bot (Linux)" guide in the partner-built Zoom plugin for Claude starts raw recording in `onMeetingStatusChanged`, a callback of the Meeting SDK's `IMeetingServiceEvent` interface, when the status is `MEETING_STATUS_INMEETING`. Condensed, without the logging:

```cpp
void onMeetingStatusChanged(MeetingStatus status, int iResult) override {
    if (status == MEETING_STATUS_INMEETING) {
        auto* record_ctrl = meeting_service->GetMeetingRecordingController();

        SDKError can_record = record_ctrl->CanStartRawRecording();
        if (can_record != SDKERR_SUCCESS) {
            return;
        }

        SDKError err = record_ctrl->StartRawRecording();
        if (err != SDKERR_SUCCESS) {
            return;
        }
    }
}
```

The bot first gets the controller from `GetMeetingRecordingController()`, then checks permission with `CanStartRawRecording()`, and only then calls `StartRawRecording()`. That last call enables raw data access, and the audio subscription follows it.